After a reorganization at an environmental agency, eight staff move from the air quality organization to the permits organization. Both are funded by the same billing account, and all purchased places are already distributed. Ravi, the tenant administrator, needs the access to follow the people.

In Claude for government, he moves seats on the **Seats** page in the tenant admin portal by lowering one organization's allocation and raising the other's. This works between organizations on the same billing account. Because no seats remain in the pool, the sequence matters. Ravi lowers air quality by eight and saves that reduction first, then raises permits by eight and saves the increase. The reduction is rejected if it falls below the number of people still seated on that tier in air quality, so its owners may need to unassign people beforehand.